To try a different model in one interactive Claude Code session without changing what new sessions start on, avoid typing the model name after the command. A direct `/model <name>`, like pressing `Enter` on a picker row, writes the `model` field in your user settings and so becomes your default. Open the picker by running `/model` with no argument, then press `s` on the model's row. The binding behind that key can be reassigned, and its name is `modelPicker:thisSessionOnly`.